**Our Python Agent SDK host talks to a gateway through `ANTHROPIC_BASE_URL`, and during slow responses I only get `ping` events. Should my code treat that as a dead session?**

No, read those frames as a sign that the session is alive. A gateway can hold a response open with keep-alive pings while Claude Code's stream watchdog, which aborts responses whose body stops streaming, waits it out. During that wait, a host that sets `include_partial_messages` in `ClaudeAgentOptions` continues to receive `ping` messages of type `StreamEvent`. Count them as liveness, and don't time the session out for silence.

```python
from claude_agent_sdk import ClaudeAgentOptions

options = ClaudeAgentOptions(include_partial_messages=True)
```

Check your version as well: before Claude Code v2.1.257, the `ping` frames stopped 5 minutes after the last real stream event.